**`client.beta.agents.create`**

`client.beta.agents.create` is the Anthropic Python SDK method that creates an agent in Claude Managed Agents, meaning a reusable config of model, system prompt and tools. It takes `name`, `model`, `system` and `tools`, and it optionally accepts a `metadata` dict. The Claude Cookbook tutorial published on April 8, 2026 reads the model from an environment variable and falls back to `claude-sonnet-5-5`.

```python
import os
from anthropic import Anthropic

MODEL = os.environ.get("COOKBOOK_MODEL", "claude-sonnet-5-5")
client = Anthropic()

agent = client.beta.agents.create(
    name="cookbook-iterate",
    metadata={"anthropic_cookbook": "claude-cookbooks/cma-iterate-fix-failing-tests"},
    model=MODEL,
    system="You are a debugging agent. Your job is to make failing tests pass.",
    tools=[
        {
            "type": "agent_toolset_20260401",
            "default_config": {
                "enabled": True,
                "permission_policy": {"type": "always_allow"},
            },
        }
    ],
)
```